A tractor dealer's developer launches a tuning job for a Claude-based spare-parts lookup assistant as a script with no chat window. The next morning she needs to know where things stand without digging through result files.

An eval hill-climb, which repeatedly changes a Claude app and rescores it on a fixed eval, leaves a readable record even when the run is headless. After every round the status table, one row per round with scores, performance and cost, is written on disk at the top of `narrative.md`. Below it sits a short paragraph on which variant is winning and why.

With the full report viewer, the NARRATIVE panel renders that file. Without it, she opens `narrative.md` directly. Provided the file is kept current each round, she or a resumed session can read the state of play in one screen.